**Are streamed thinking summaries beta, or limited to the Claude API?**

*We reach Claude through a cloud provider. I had the impression that streaming a summary of Claude's reasoning was a first-party beta.*

That impression is wrong on both counts. Streaming thinking summaries, where a request sets `display` to `"summarized"` in the `thinking` field and receives a summary of Claude's reasoning ahead of the answer, has stable status on every one of these platforms:

- Claude API
- Amazon Bedrock
- Amazon Bedrock (bedrock-runtime)
- Claude Platform on AWS
- Claude Models on Google Cloud (Anthropic managed)
- Claude Models on Google Cloud (Google managed)
- Microsoft Foundry

Both Google Cloud offerings are included, whichever company manages them, and so are both Bedrock entries.